**Q: In `plan` mode my Claude Agent SDK `canUseTool` callback never sees Claude's web searches. I believed every unapproved call came to me. Who's deciding?**

Probably auto mode's classifier, a model that reviews actions and allows or blocks them. In the `plan` permission mode, when auto mode is available and no allow rule approves the call, Claude Code can send certain calls to that classifier instead of your `canUseTool` callback. Examples are shell commands, web fetches, web searches, and calls to MCP tools that their server marks read-only.

This review is on by default, and setting `useAutoModeDuringPlan` to `false` turns it off. While it's off, web searches and calls to MCP tools marked read-only reach your callback when no allow rule approves them.